A technical writer on a documentation team wants to give colleagues a shortcut they can type in Claude Code, and he asks what format it should take. In the minimal plugin example of the plugin-structure skill, within the plugin-dev plugin of anthropics/claude-plugins-official, a plugin command is a markdown file placed in the `commands/` directory. It begins with frontmatter, a short block of fields between two `---` lines, holding `name` and `description`. A markdown body of instructions follows. The sample `commands/hello.md` starts like this:

```markdown
---
name: hello
description: Prints a friendly greeting message
---

# Hello Command

Print a friendly greeting to the user.
```

Since the format is ordinary markdown, he writes his instructions as prose under the closing `---` line.